A math tutoring service starts hard problems on Claude Fable 5.2, and its own router hands some conversations to Claude Opus 5 midway. The developer wonders whether the second model sees the reasoning that the first one did.

It doesn't. Claude Opus 5 can't read the thinking blocks that Claude Fable 5.2 produces. When a router or fallback moves a conversation that way, the API drops those blocks before Claude Opus 5 receives them. The request succeeds, and the dropped blocks aren't billed, but the turns after the switch run without that reasoning. The developer should expect this on any path from `claude-fable-5-2` to `claude-opus-5`.

The opposite direction works differently: Claude Fable 5.2 reads Claude Opus 5's blocks, so a conversation moving onto it keeps its earlier reasoning.